**My tool integration misbehaves and I can't see why. Where do I look first?**

*I send Claude requests from my own HTTP client, with no SDK, and something goes wrong after the first tool call.*

Read the JSON bodies of the requests and responses. Calling the Claude Messages API without an SDK is one situation where the raw bodies of a tool loop matter, and debugging what your code sends is the other. You are in both.

A tool loop is the pair of requests behind one tool call, so four bodies are involved. Check that the second request repeats the first, includes the first response's `content` as an `assistant` message, and puts a `tool_result` in a `user` message with a `tool_use_id` equal to the call's `id`.